OpenTelemetry export is a feature that Anthropic announced in beta on October 14, 2026. It sends spans, the units that make up a trace, for two kinds of activity: Messages API requests and Claude Managed Agents sessions. The spans go to the customer's own tools. The announcement was titled "Trace API requests and agent sessions with OpenTelemetry" and was listed for API accounts.